"Refresh BEFORE Expiration" is a best practice in the OAuth token lifecycle guide of the partner-built Zoom plugin. It recommends renewing a Zoom access token with a buffer of 5 minutes before expiry, where `expiresIn` is the time remaining in milliseconds:

```javascript
if (expiresIn < 300000) {
  await refreshToken();
}
```

The guide contrasts this with waiting for an API call to fail with a 401 error and refreshing only then, a pattern it labels "Too late!".